`claudeCode.attachOpenFile`, the Attach Open File setting, governs whether the Claude Code VS Code extension automatically sends the path of the file you have open. Turn it off to stop that. One exception remains: with the setting off, the file stays out unless your message includes text you selected in it.